**Q: An MCP server says its event supports several delivery options. If I just call subscribe, which one does my client end up using?**

SEP-3415, the MCP Events extension (created 2026-10-05, status Final), covers this in its non-normative client SDK guidance. Each event type advertises a `delivery` list naming the modes the server offers for it. The client SDK intersects that list with the modes your client is configured to use, then takes the first match in a fixed order: webhook, then push, then poll. Webhook means the server POSTs signed events to a callback URL, push means a long-lived `events/stream` request, and poll means repeated `events/poll` calls. When none of the modes listed for that event type is usable by your client, the SDK raises `NoCompatibleDeliveryMode`.